**Q: Where in the Enterprise Admin Console do I let people move their Claude Desktop on 3P data with a zip file? And can I limit it to one team?**

Go to the **Capabilities** page of the Enterprise Admin Console and find **Claude.ai data import**. Turn on both switches there: **Enable import** and **Enable export for import on another device**. Both settings are off by default for Claude Desktop on third-party (3P), and you should review what can leave and enter a device before you turn them on. To turn them on for only some users, use a per-group permission policy. Then send the export steps to the users who are moving, since they do the export and import themselves.